**We're an Azure shop. Can self-hosted Managed Agents keep its credentials in Key Vault?**

*Our team already runs everything through Azure Key Vault, and I'd love for the agents' vault credentials to end up there too. What settings does the server want?*

Yes, Azure Key Vault is supported. In the settings file of your self-hosted Claude Managed Agents server, add a `secret_store` section whose type is `azure_key_vault`:

```yaml
secret_store:
  type: azure_key_vault
  vault_url: https://my-vault.vault.azure.net
  prefix: cma-server-prod--
```

Put your key vault's address in `vault_url`, and use `prefix` for the name prefix reserved for the server's secrets, with `cma-server-prod--` as an example. The server then writes the secret of every new vault credential to that key vault and stores just a reference in its database. Run `cma-server validate-store` against the key vault before depending on it.